# The Schema in the NIH/FDA Clinical Trial Protocol Template

Anthropic's healthcare GitHub repository (anthropics/healthcare) includes a Claude Code skill named `clinical-trial-protocol`. Among its assets is `FDA-Clinical-Protocol-Template.md`, a suggested format for Phase 2 and 3 trials funded by the National Institutes of Health (NIH) and conducted under a Food and Drug Administration (FDA) Investigational New Drug (IND) or Investigational Device Exemption (IDE) application.

Section 1.2 of the template is called the Schema. It should hold a diagram that gives a quick "snapshot" of the study, with enough detail to convey an overview of the design, and ideally it fits on 1 page.

Three example schematics show the expected level of detail: a flow diagram, a process diagram and a timeline diagram. A randomized controlled trial is the sample case for each of them. One may suit a given study better than another, but none is meant to be used unchanged. The author revises the chosen example with study-specific information and adapts it to the planned design, for instance by changing the method of assignment to study group or by adding study arms or visits.

The diagram is tied to Section 1.3, the Schedule of Activities. Each time point in the schematic should correspond to a time point in that schedule; the template's illustrations are "Visit 1, Day 0" and "Visit 2, Day 30 ± 7".

After the protocol summary comes Section 2, Introduction. No text is entered directly under that heading. Its subsections carry the background information and the rationale for the trial as a brief overview, approximately 3-7 pages, and the template considers it appropriate to refer to the Investigator's Brochure (IB) for more detail.